`account_credentials` is what Zoom Server-to-Server (S2S) OAuth access tokens are minted with, according to the "Server-to-Server OAuth With Webhooks" guide in the partner-built Zoom plugin from Anthropic's knowledge-work-plugins repository. Once the backend holds an S2S token, it uses that token to make server-side calls to the Zoom REST API. The guide assigns correct minting to the plugin's zoom-oauth skill and the API calls to its zoom-rest-api skill.